`view`, `str_replace`, `create` and `insert` make up the command set of Claude's text editor tool, the Anthropic-defined tool for working with text files. `view` shows a file's contents or lists a directory, `str_replace` swaps one string in a file for another, `create` makes a file, and `insert` adds text at a specific line number. The tool is client-side, so an application that offers it through the Messages API has to handle every one of these commands itself.